**Q: In our Claude Academy export, a colleague who definitely had a badge now shows "Completed" with no badge date. Is the file broken?**

Probably not, since that is how the Org reports CSV represents a deleted badge. The CSV is the download of your organization's Claude Academy report, with a row for each learner and course. Once a learner's completion badge has been deleted, the `state` column in that row reads Completed rather than Badge earned, and the `badge_issued_at` column is left empty. The row stays that way until the learner claims a new badge. If your colleague's badge was deleted, the export is accurate, and claiming a new one ends that state.